While a change to their live wedding-venue proposal writer waits for Anthropic's approval, the founders notice that a venue manager is still named as a tester from months ago and consider deleting her entry as housekeeping.

They should check first what she approved. For a Linked billing app on Claude Platform (beta), removing a test user ends every connection to the app that this person approved. During a live app's change review, those connections can include one to a customer's organization. If the venue manager approved the link for her paying venue, deleting her from the **Test users** list can end that link. New requests billed to an affected organization typically stop within about 10 seconds and are refused with `user_profile_billing_not_authorized`.